The "Absent is not zero" file in Anthropic's Small Business plugin holds that zero and absent are different facts and that most APIs conflate them. Faced with a revenue of `0.0`, an empty date or a `null` count, a skill is told to decide which reading is plausible. The file notes that a company with no revenue is rare, while a data provider with no figure is common. When zero is implausible, the skill should read the value as unknown and say unknown.